**Can a non-developer on my team configure all the web tool options for an agent through the Console form?**

Part of it is form-based, and part means editing the configuration directly. For a Claude Managed Agents agent, the agent form in the Claude Console has a **Built-in tools** card. Its `web_search` and `web_fetch` rows are where you set allowed or blocked domains.

Two other settings go in the **Raw** view of the agent's configuration: `user_location`, which localizes `web_search` results, and `max_content_tokens`, which caps how much fetched page content `web_fetch` includes in the context. Your teammate can manage domains from the card and switch to Raw for those two.